To keep his screen tidy, a developer at a music school reaches for a new terminal tab. He is swapping the credential on the MCP tunnel behind the school's lesson-planning assistant in Claude Enterprise, and the extra container he started on Docker Compose didn't authenticate.

He should stay where he is. Recovery from a failed second tunnel client runs in the same shell as the connect token switch, because that shell holds the variables set when the second client started in the deployment directory:

```bash
OLD=$(docker compose ps -aq tunnel-client)
docker compose up -d --no-deps --no-recreate --scale tunnel-client=2 tunnel-client
NEW=$(docker compose ps -aq tunnel-client | grep -v "$OLD")
```

Here `$NEW` is the container ID of the second tunnel client, the one that reads the new connect token. The first recovery commands depend on it: `docker logs "$NEW"` to read the cause, then `docker rm -f "$NEW"`. Meanwhile the old client keeps serving, though it reads the stored token if it restarts.